**Q: When I paste my exported memories into Claude, does it save the whole block of text as is? And do I still have to wait a day?**

In Claude's new memory experience, neither is the case. After you paste the text from your previous AI provider into the import text box and click "Add to memory," Claude extracts key information and stores it as individual memory entries, which you can review in the memory panel. Your updated memory appears shortly after the import completes; the wait of up to 24 hours belongs to the legacy memory experience. Memory imports are experimental and still in active development, so Claude may not always successfully incorporate imported memories.